**A link to a public diagram renderer is only a URL, even with my content encoded in it. Claude Code's auto mode approves those on its own, doesn't it?**

It stopped doing so in Claude Code 2.1.261. Auto mode was changed to treat a link that packs content into a public diagram renderer's URL as an upload to that site. Such a link is no longer auto-approved unless you asked for it.

Another safety check was widened in 2.1.261 too. The dangerous-`rm` safety prompt was extended to also catch `rm -rf` on positional parameters, and `rm -rf` inside double-quoted `sh -c` scripts.